**Is Enterprise Frontier Safeguards generally available yet? And which terms cover it?**

Enterprise Frontier Safeguards (EFS) is still in beta. You get access under the agreement your organization has with Anthropic. Examples of such agreements are the Internal use only terms, the Commercial Terms of Service (https://www.anthropic.com/legal/commercial-terms), and the Service Specific Terms (https://www.anthropic.com/legal/service-specific-terms). If someone on your team asks what governs your use of EFS, point them to your agreement with Anthropic, and tell them that the feature currently carries beta status.